Attaching to a background agent after updating Claude Code used to trigger a slow upgrade of the stale session. That upgrade now happens in the background as soon as the update finishes, so it is not left for attach time. In the agents view, pressing Ctrl+X on a completed session deletes it for good. The release that made both changes is Claude Code 2.1.206.